Claude Opus 4, Claude Opus 4.1, Claude Sonnet 4, and Claude Sonnet 4.5 share one thinking type on the platforms that still serve them. That type is extended thinking, the deprecated `"enabled"` setting that takes a `budget_tokens` budget, and no other thinking type is offered. All four models interleave, which means thinking between tool calls, when a request sends the `interleaved-thinking-2025-05-14` beta. Their current status is listed under Claude Platform's model deprecations.